A team may own a spreadsheet model that everyone agrees is right, yet have no written list of what makes it right. That known-good file is enough to get started with graded work in Claude Managed Agents (beta). The team has Claude analyze the file, then converts the analysis into explicit criteria that can each be scored separately. Those criteria become the rubric for an outcome, the statement of "done" that the agent iterates toward, and are submitted in the `rubric` field of `user.define_outcome`.